**Context and precision in the same RAG retrieval**

A retrieval-augmented generation (RAG) pipeline can have both an understanding of context and precise matching of exact terms such as "INC-2023-Q4-011". The first comes from semantic search, and the second comes from lexical search using BM25 (Best Match 25). Merging the output of those two systems is the approach that Anthropic's Claude with Google Cloud's Vertex AI course teaches as hybrid search.